**We had the Compliance API off for two weeks. Can support restore the activity from that gap?**

No. While the Compliance API is off, it doesn't record activity events, and those events can't be recovered later. Turning the setting on doesn't fill in the two missing weeks.

To change the setting for the Anthropic organization created during setup of Claude Models on Google Cloud (Anthropic managed):

1. Open the Claude Console.
2. Go to the Compliance page at `platform.claude.com/data-controls/compliance`.
3. Use the **Compliance API** toggle.

The Activity Feed is available through the API on this offering, at the base URL without the workspace.